The Messages API is the API that carries Enterprise Frontier Safeguards (EFS) for customer traffic. EFS for customer traffic applies when a company serves Claude to its own customers, and it lets eligible customers use supported models with their safety data in a bucket that the company or the customer holds. The feature is in beta. On every platform where EFS for customer traffic is offered with listed API support, the Messages API is the single API named.